**Checking an eval by grading twice**

An eval, the list of attributes and passing conditions for a skill's output, can itself be tested. In the Claude Academy course AI Fluency for Scientists (beta), the learner grades the skill's result first and then asks Claude, in the same chat:

```
Grade that result against this eval:

[your eval]

Give me pass or fail for each line, with the evidence.
```

Any line on which the learner and Claude disagree is too vague and should be rewritten.